**I've been reading through the equity-research plugin in anthropics/financial-services. My impression is that `/screen` doesn't hold the screening method itself and just hands the work to a skill. Have I got that right?**

That matches the file. The body of `plugins/vertical-plugins/equity-research/commands/screen.md` is short, and its main instruction to Claude is a single sentence:

```
Load the `idea-generation` skill and run quantitative screens or thematic sweeps to surface new investment ideas.
```

So the command points Claude at the `idea-generation` skill and names two kinds of search, quantitative screens and thematic sweeps, with the goal of surfacing new investment ideas. The command file lists no screening metrics or thresholds of its own. Its only other instruction concerns the user's criteria: use them when given, and ask when they are missing.